**Showing live progress in an interactive agent UI**

A complex request such as "refactor the auth module and update the tests" can chain dozens of tool calls across many turns before the Claude Agent SDK delivers its final result. An interactive interface benefits from showing what the agent writes and which tools it calls while that work is under way. To present this live text and these tool calls to the person using the UI, enable streaming.